`spl_...` and `slir_...` IDs identify different resources in the Spend Limits API for Claude Enterprise. A spend limit ID such as `spl_01AbCdEfGhIjKlMnOpQrSt` goes to `client.beta.organization.spend_limits.retrieve` and `.delete` in the Python SDK. An increase request ID such as `slir_01AbCdEfGhIjKlMnOpQrSt`, naming a member's request for a higher limit, goes to `increase_requests.retrieve`, `.approve`, and `.deny`. Both calls below need an Enterprise Admin API key with `read:spend_limits`.

```python
import anthropic

client = anthropic.Anthropic()

spend_limit = client.beta.organization.spend_limits.retrieve(
    "spl_01AbCdEfGhIjKlMnOpQrSt"
)
increase_request = client.beta.organization.spend_limits.increase_requests.retrieve(
    "slir_01AbCdEfGhIjKlMnOpQrSt"
)
```